`./scripts/bootstrap` is the first of two commands in the development setup of the Anthropic SDK for Rust, as given in the contributing guide of the GitHub repository anthropics/anthropic-sdk-rust. After running that script, a contributor runs `cargo build`. The guide shows the commands in this order:

```sh
./scripts/bootstrap
cargo build
```